An `API Error` in Claude Code and an **Update required** dialog in Claude Desktop are what developers see when their app is too old for the HIPAA configuration, a Claude Enterprise organization setting. On an outdated Claude Code, each request fails with the `API Error`, which names the minimum version and the version the developer is on. On an outdated Claude Desktop, the dialog tells the developer to update Claude Desktop to continue using the **Code** tab.